An inventory app for a used-bookstore needs Claude's answers to begin with a curly brace so that its parser can read them. Years ago the developer got this by writing the first character of Claude's reply himself and placing it at the end of the conversation for the model to continue.

This technique is a prefilled response, or prefill: text supplied by the application as the last assistant turn. Starting with Claude 4.6 models and Claude Mythos Preview, prefilled responses on the last assistant turn are no longer supported. An application that relied on prefill with earlier Claude models has to move to an alternative when it migrates.

The developer should remove that final assistant turn from his Claude API requests. The prompting guidance titled "Migrating away from prefilled responses" covers the alternatives in detail.